Most real questions need both internal and public data, Anthropic says of its Claude Science research app: internal context is pulled through a connector and grounded against public reference data through a skill, giving an analysis the scientist can verify line by line. Public-record answers that benefit from precise, reproducible queries combined with other sources call for a scientific data skill. Answers held in an ELN, a CTMS, a regulatory document repository, or another in-house system where entitlements matter call for a connector. This advice appears in the Claude Science product guide.